**Q: Am I right that the qpdf command for stripping a PDF password, as the research-agent `pdf` skill shows it, has you supply the password? And can qpdf rotate just one page?**

Yes on both counts. The `pdf` skill in Anthropic's claude-agent-sdk-demos repository gives these commands:

```bash
# Rotate pages
qpdf input.pdf output.pdf --rotate=+90:1  # Rotate page 1 by 90 degrees

# Remove password
qpdf --password=mypassword --decrypt encrypted.pdf decrypted.pdf
```

The removal command passes the password with `--password=mypassword`, adds `--decrypt`, reads `encrypted.pdf` and writes `decrypted.pdf`. In the rotation command, `--rotate=+90:1` carries the angle before the colon and the page number after it, so page 1 of `input.pdf` is rotated by 90 degrees and the result is saved as `output.pdf`.